Identity providers that audience-restrict access tokens were the reason for an addition to Claude Desktop's third-party (3P) configuration on 2026-08-13. From v1.30096.1, the app could include an RFC 8707 resource indicator both when signing in to the gateway and when refreshing a token. Administrators enabled this through the optional `resource` subfield of `inferenceGatewayOidc`, written `inferenceGatewayOidc.resource`.